**Q: When someone ends one of their sessions on purpose, does that show up in Anthropic's Compliance API? What detail would I get?**

Yes. The Compliance API's activity feed, `GET /v1/compliance/activities`, has a `session_revoked` activity (the `SessionRevoked` object), which records that a user revoked a specific session. It is a lean record with only the fields common to activities: `type`, `actor`, `id`, `created_at`, `organization_id` and `organization_uuid`. Of these, `actor` is required and the rest are optional, and the two organization fields can be `null`. There are no extra fields specific to this activity type, so don't expect a reason for the revocation. To list only these records, filter by type:

```
GET /v1/compliance/activities?activity_types[]=session_revoked
```